All of a seed company's cloud storage is on Google Cloud, and its agronomists use an internal Claude tool to compare field-trial notes. The developer wonders whether an AWS account is needed, then finds that the freshly added bucket can't be picked while creating a workspace.

No AWS account is required for the bucket. Customer-owned storage for Enterprise Frontier Safeguards (EFS), in beta on Claude Platform, can be either an Amazon S3 bucket or a Google Cloud Storage bucket. In both cases, workspaces can use the bucket only after **Test setup** passes.

So the first check for an unselectable bucket is whether it passed **Test setup**. Buckets are added on the Claude Console's Data retention page with **Organization** selected at the top. If the test passed and the bucket still can't be selected, or if the Claude Console doesn't finish creating the workspace, contact your Anthropic account team.